**Dedicated (declarative) tools versus a bash tool**

Dedicated tools, also called declarative tools, give an agent harness an action-specific hook with typed arguments that it can intercept, gate, render or audit. Anthropic's agent harness design article contrasts them with a bash tool. Bash gives Claude broad programmatic leverage, but the harness (the software that handles Claude's tool calls) receives only a command string, which has the same shape for every action. The article notes that Claude doesn't necessarily know an application's security boundary or UX surface, which is the case for promoting certain actions to dedicated tools.